**Ranking attribution lines when causes stack up**

Attribution lines are the output of `prefix_diff.py`, each describing one edit between two Claude API requests, for example `messages[2] (user) content[1] (text) removed`. They become the unit of work when several history edits land on the same request, which is usual in request-building code that grew over time. The break pattern is then set aside as the organizing unit: rank the lines and give each its own diff. This applies to preserved-thinking models such as Claude Fable 5.2 and Opus 5.5+, where such edits invalidate later `thinking` blocks.